Version 1.34 is the minimum `ant` CLI release that can apply a vault definition, because earlier releases of `ant apply` do not manage vaults, which hold the credentials that Claude Managed Agents sessions use. An older CLI fails to recognize the resource kind of such a file, and the same failure appears on a current CLI when the file's `type: vault` line is gone. Anyone who meets this with `vault.yaml` in the Sentry autofix quickstart (`anthropics/claude-quickstarts`) should upgrade the CLI or put the line back, depending on the cause.